**Is measuring once at startup enough for an MCP App in Claude?**

It isn't. Both the display mode and the size change during the life of a view, which is one rendered instance of your app's UI. The user may drag the side panel's edge, move the view to full screen, or narrow the window. Run your layout again on each `hostcontextchanged` event. In this TypeScript, `app` is the view's `App` instance, and the `addEventListener` call requires `@modelcontextprotocol/ext-apps` 1.4.0 or later:

```ts
function layOut() {
  const size = app.getHostContext()?.containerDimensions;
  document.body.classList.toggle("compact", !!size && "width" in size && size.width < 600);
}

app.addEventListener("hostcontextchanged", layOut);
await app.connect();
layOut();
```